Which stored secrets are still active, and when was each last touched? Wen, who took over a nonprofit's Terraform setup from a departing volunteer, wants those answers for an inventory.

The `anthropic_beta_vault_credential` resource of the Anthropic Terraform provider, which manages a credential stored in a vault, exposes four read-only attributes. `id` is the credential's unique ID and has the form `vcrd_...`. `created_at` and `updated_at` are timestamps in RFC 3339 format. `archived_at` records when the credential was archived and is null if it is not archived.

For the inventory, Wen identifies each credential by `id`, checks `archived_at` to separate archived credentials from the rest, and reads `updated_at` for the most recent update. All four are strings, and because they are read-only, Wen does not set them in the configuration.